**What a missing Resume option means in self-hosted Managed Agents**

**Resume**, on an agent's page in the console of a self-hosted Claude Managed Agents server, lifts a pause. When the page doesn't show it, one possible cause is that risk detection, the feature that reviews sessions and can pause agents, is off on that server. Risk detection is off if you use your own authorization service, or if the server is set up for several tenants or to reject calls with no workspace. A `risk_detection.serve` value of `false` is another cause to check.